An operating partner evaluating a gym chain says the financial statements tell her little about how the business runs. She wants to know how many members it has, how many leave and how full its sites are.

Workbooks built with the datapack-builder skill, from the Investment Banking plugin in Anthropic's financial-services GitHub repository, keep such data on Tab 5, Operating Metrics. The tab holds non-financial KPIs (key performance indicators) and operational data, and its contents depend on the industry. The skill lists unit volumes, customer counts and locations; productivity metrics such as revenue per employee, per store or per unit; capacity utilization; market share; customer retention/churn rates; and industry-specific KPIs. For the gym chain, member numbers fall under customer counts, departures under churn rates, and how full the sites are under capacity utilization.